A release engineer set up a nightly job in Claude Desktop's Code tab that updates a OneNote page with build results. He had already clicked **Always allow** for `onenote_update_page` in a daytime session, yet the nightly run still asks.

This is expected with the local Microsoft 365 connector in Claude Desktop 20.12914.0 or later. In a scheduled task's run in the Code tab, an approval for a write tool covers only that run, and an **Always allow** from another session doesn't count. He has to approve the tool within the run itself.

A Code session in bypass permissions mode differs: Claude calls write tools with no prompt, except for eleven that prompt by default. Those are `outlook_delete_event`, `outlook_respond_to_event`, `outlook_set_vacation`, and the eight send tools, such as `outlook_send_mail` and `teams_send_chat_message`.